**Q: Just confirming before I wire this up: in a Zoom Meeting SDK signature, I pass 0 for someone attending and 1 for the person hosting?**

That's right. According to the Meeting SDK Signature Playbook in the partner-built Zoom plugin for Claude, `role` set to `0` means join as attendee, and `role` set to `1` means start as host. The rule is that the value must match what you are actually doing. The playbook names two failures tied to getting it wrong: "Invalid signature", which can come from generating a signature for role=1 but then joining (or vice versa), and 4003 Invalid Parameter, which is common on Web "start" flows and can come from a role mismatch.